Priya, a backend developer, has rewritten the billing logic on her branch. She already ran `/code-review` in her Claude Code session, but the change is risky and she wants a more thorough second pass before she opens it to teammates.

Claude Code offers that through ultrareview, a deeper review that runs in the cloud. The ordinary `/code-review` command runs locally in her own session. Adding the `ultra` argument escalates to the cloud review:

```text
/code-review ultra
```

Priya must be authenticated with a claude.ai account, which is one of several requirements. Organizations with Zero Data Retention enabled, the HIPAA configuration applied to Claude Code and Cowork, or customer-managed encryption keys can't run it. On Amazon Bedrock, Google Cloud's Agent Platform and Microsoft Foundry, the same command runs a local review.